Issue #22 was the most recent successful run of the Long-Horizon Coding Agent Demo recorded in the archived repository's ONBOARDING.md guide. It finished with 54/54 tests passing: 3 shared, 7 infrastructure, 6 backend and 38 frontend. The guide's author judged frontend the most thoroughly tested area and shared/infrastructure under-tested, and observed that the agent tends to write more frontend tests when given freedom. The guide lists the agent's model as `us.anthropic.claude-opus-4-6-v1` via Amazon Bedrock.